The `anthropic` Ruby gem supports Ruby 3.2+. Users also run it on Ruby 4 (Prism) and on JRuby, neither of which CI covers. Both have broken on load-time edge cases before, namely bytecode precompilation of unusual syntax and constant resolution during `require`. The CLAUDE.md in anthropic-sdk-ruby accordingly tells contributors to "keep load-time code boring" and to take reports from those runtimes seriously.